**Variants of `BetaManagedAgentsStreamSessionEvents` (Rust SDK)**

`BetaManagedAgentsStreamSessionEvents` is the type of each item on a Claude Managed Agents (beta) session stream. Its variants include `AgentMessage`, `AgentToolUse`, `AgentMcpToolUse`, `AgentCustomToolUse`, `UserToolConfirmation`, `UserCustomToolResult`, `SessionError`, `SessionStatusIdle` and `SessionStatusTerminated`. A Rust loop fetches items with `try_next()`, matches the variants it cares about, and closes the `match` with `_ => {}` for all others.

```rust
use anthropic::types::beta::sessions::events::BetaManagedAgentsStreamSessionEvents as Event;

while let Some(event) = stream.try_next().await? {
    match event {
        Event::SessionError(event) => eprintln!("Session error: {:?}", event.error),
        Event::SessionStatusTerminated(_) => break,
        _ => {}
    }
}
```